Manual paging code is unnecessary when reading organization members, invites, workspace members or API keys from the Claude Admin API with the Python SDK. A `for` loop over the list result requests the next page whenever it needs one. The size of each of those pages, as opposed to the total number of results, is what the `limit` argument controls. The count below covers the organization's members across all pages.

```python
client = anthropic.Anthropic()

total = 0
for user in client.organization.users.list(limit=10):
    total += 1
print(total)
```